**I always figured one token per character. Is that how Anthropic's Claude moderation estimate sizes the input?**

No. The estimate assumes 1 token per 3.5 characters, so a one-to-one count would overstate the input 3.5 times relative to it. The scenario is a social platform with 1 billion posts a month at 100 characters each, which makes 100B characters. Dividing by 3.5 gives 28.6B input tokens, or 28,600 MTok (millions of tokens).

At $0.10/MTok, that input costs $2,860 USD per month on Claude Haiku 5.5. At $5.00/MTok, it costs $143,000 USD on Claude Opus 5, and the same $143,000 on Claude Opus 4.8. These amounts cover input only, and output tokens are added separately. The ratio is an assumption of the estimate, and actual costs might differ.